A general manager reviewing response times asks which part of the process is accountable for the weeks between a customer receiving defective parts and a new vendor being asked to bid.

For Chain 5 of Anthropic's claude-for-manufacturing plugin, the headline metric is time from escape to alternate-source RFQ issued, where an escape means nonconforming parts reached a customer and an RFQ is a request for quote. The supplier-caused flag contract assigns it to two consecutive segments, with no single skill owning the whole. The first segment, detection and investigation, runs from `escape_detected_at` to `determination_made_at`; `ncr-writeup` owns detection and containment, and `root-cause-capa` owns investigation. The second, the sourcing handoff, runs from `determination_made_at` to `rfq_issued_at` and is owned by `supplier-quote-request`. The middle timestamp ends one segment and begins the other.